Priya writes code for a greeting-card generator but only tries out prompts for a sister product, a gift-suggestion bot. Her manager wants her access to reflect that. Claude Platform allows it, because a member can hold a different role in each workspace:

| Role | Permissions |
| --- | --- |
| Workspace User | Playground only |
| Workspace Limited Developer | Create and manage API keys, use the API, with some Claude Console limits |
| Workspace Developer | Create and manage API keys, use the API |
| Workspace Admin | Manage workspace settings and members |
| Workspace Billing | View workspace billing information |

Priya becomes Workspace Developer in the card workspace and Workspace User in the gift workspace. Workspace Billing is inherited from the organization billing role and cannot be assigned manually. On Claude Platform on AWS and Claude Models on Google Cloud (Anthropic managed), the cloud provider's IAM controls access and workspace roles aren't assigned.